**How an MCP tool asks for more input partway through a call**

A tool on a modern Model Context Protocol connection (revision 2026-07-28) sometimes cannot finish without something from the client. It signals this by answering `tools/call` with `input_required` and placing the needed request inside: `roots/list`, sampling, or an elicitation. After supplying the answer, the client retries the same tool call, and every retry gets a new JSON-RPC id. Once the status is `complete`, the retries stop. This pattern is called multi-round tool results, abbreviated MRTR.